**Roles compared: the pieces of the Code with Claude workshop on Microsoft Foundry**

Anthropic's Code with Claude includes a hands-on workshop titled "Build AI agents using Claude in Microsoft Foundry". Four named pieces appear in the workshop's description on claude.com, and each plays a different part on the way to a working agent.

| Piece | Its part in the workshop |
|---|---|
| Claude | This is Anthropic's AI model, which participants provision. |
| Microsoft Foundry | Participants provision Claude here. |
| MCP (Model Context Protocol) server | Claude gets connected to it, and the description calls it "a real MCP server". |
| Claude Code | Participants use this Anthropic coding tool to make the connection. |

Microsoft Foundry and Claude Code are therefore tied to separate tasks. Foundry belongs to the provisioning task, while Claude Code belongs to the task of connecting Claude to the MCP server. The description lists provisioning first, the MCP connection second and building the agent third, in a single sentence: "In this hands-on workshop, you'll provision Claude in Microsoft Foundry, connect it to a real MCP server with Claude Code, and build a working agent."

According to the same description, attendees leave with running code and a cupcake. The session's page also offers a recording to watch.